`aws-external-anthropic:GetWebhook` gives a principal on Claude Platform on AWS access to `GET /v1/webhooks/{id}`, and the response holds webhook metadata and nothing more. The webhook's signing secret is left out because signing secrets are write-only. Allowing this AWS IAM action lets a principal look up a webhook's details without handing that principal a way to read the secret.